**`anthropic_telemetry_destination` and refused keys**

`anthropic_telemetry_destination` manages an OpenTelemetry destination in the Anthropic Terraform provider. Like workspace members and external keys, it should be changed on the Claude API with an `org:admin` credential in the provider block, not with a personal or service account key scoped to the organization. The risk shows up when an apply replaces the destination's credentials. If the API refuses the key, the old credentials stay in place, and exports end as soon as your observability platform revokes them.